**What output format does the RAG cookbook ask the grader for? Just true or false?**

More than that: it requests XML with the reasoning first and the verdict second. In the Claude Cookbook guide "Retrieval augmented generation", the LLM-as-judge prompt (a prompt that has Claude Sonnet 5.5 grade a generated answer against a reference answer) ends with the instruction "Respond in the following XML format:" and this template:

```xml
<evaluation>
<content>
<explanation>Your explanation here</explanation>
<is_correct>true/false</is_correct>
</content>
</evaluation>
```

The `<explanation>` element holds the judge's reasoning, and `<is_correct>` holds the true or false decision. The guide's Python function `evaluate_end_to_end` prints the whole reply and extracts the verdict from `<is_correct>`.